**Q: I always assumed an AI agent like Claude Code was just a language model working alone with whatever it already knows. Can agents draw on anything else?**

They can. An AI agent is software that acts in its environment to complete a defined goal, and it isn't limited to the language model at its center. Agents can be given access to three kinds of help: tools, external services, and even other AI agents. Each of these gives the agent more ways to reach its goal. Claude Code shows the idea in a coding setting, since it runs terminal commands, searches the web, and connects to external tools while it works.